**Variables that turn off feature-flag fetching in Claude Code**

`CLAUDE_CODE_DISABLE_FEATURE_FLAGS`, `DISABLE_TELEMETRY`, `DO_NOT_TRACK`, and `CLAUDE_CODE_DISABLE_NONESSENTIAL_TRAFFIC` can each stop Claude Code from fetching feature flags. Feature flags are switches that Claude Code retrieves from Anthropic to turn certain features on. Each variable has its own values that disable the fetch. In a session where one of them holds such a value, flag-gated features are unavailable, apart from exceptions specific to a feature. Setting these variables is one of several situations in which the fetch is skipped.